tinyfish-monitor is the component of the TinyFish plugin for Claude that watches the web over time, using TinyFish Monitors. It can monitor changes on any web page, or it can track a topic across the web. A recurring monitor can be set up on a URL for uses such as price tracking, catching a price drop, or checking availability.